Device keys are a control for Claude desktop extensions that applies to a computer, and an IT administrator sets them. A desktop extension is a local MCP server that a member installs in Claude Desktop. With device keys, extensions can be turned off on a computer, the directory can be turned off there, or members can be prevented from installing unsigned extensions there. They can be used together with an organization's Upload, Allowlist and Block all controls.